**Sending an event to a session feels like a "create" operation. Why doesn't `CreateSession` authorize it on Claude Platform on AWS?**

`CreateSession` maps to `POST /v1/sessions`. Once a session exists, any write to its events, resources or threads falls under the IAM action `UpdateSession`, which authorizes these routes:

```text
POST /v1/sessions/{id}
POST /v1/sessions/{id}/events
POST /v1/sessions/{id}/resources
POST /v1/sessions/{id}/resources/{id}
DELETE /v1/sessions/{id}/resources/{id}
POST /v1/sessions/{id}/threads/{id}/archive
```

Deny rules are affected too. A policy that denies `aws-external-anthropic:Create*`, `Delete*` or `Archive*` doesn't prevent a principal from sending events, adding or deleting session resources, or archiving session threads.